To check a new browser driver before any model is involved, write the tool call yourself. A hand-made `BetaToolUseBlock` names the member in `name` and sets `toolset_name` to `'browser'`, as in this `navigate` call:

```ts
const result = await browser.toolResult({
  type: 'tool_use',
  id: 'toolu_1',
  toolset_name: 'browser',
  name: 'navigate',
  input: { url: 'example.com' },
});
```

No API request is needed, and the call still passes through the policies and `confirm`. The method that accepts the block is `toolResult()`, available on a driver instance for `browser_toolset_20260801` in the beta helpers of the Anthropic TypeScript SDK.